Twelve marketing writers want to experiment with prompts, and Elena, who administers the company's Claude Console organization, isn't sure what access to give them. Most only want to try ideas in the browser, though one or two may build integrations later.

The `user` organization role suits them. It grants Console and playground access without API keys. The recommended practice is to start new members as `user` and promote them when they need more. With the Admin API in the Python SDK (`anthropic>=1.1.0`):

```python
import anthropic

client = anthropic.Anthropic(profile="admin")
email = "writer@example.com"
client.beta.organization.invites.create(email=email, role="user")

# Later, once the invite has been accepted:
teammate = next(iter(client.beta.organization.users.list(email=email)), None)
if teammate:
    client.beta.organization.users.update(teammate.id, role="developer")
```

The invite sends a real email. Promotion is possible only after acceptance, when the writer appears in `users.list()`.